**How to give a second product team its own space in a Claude Console organization**

A Claude Console organization is where a company builds with the Claude API. When a new team starts calling Claude alongside an existing one, a workspace keeps its members, limits, and created resources apart.

1. **Add a workspace.** The organization already has a default workspace, as every organization does. Create another for the new team. The same approach works for separating environments instead of teams.

2. **Choose its members.** An added workspace can have its own member list. Each person keeps the single organization role they already hold, such as admin or developer, and also has a role in each workspace they can use. Someone who works for both teams therefore has two workspace roles and still only one organization role.

3. **Set its limits.** A workspace you add can carry its own spend limits and its own rate limits, so the new team's numbers can differ from the first team's.

4. **Decide how far the team's key reaches.** Developer API keys, the keys that call Claude, work in one workspace or in several. Reaching several workspaces does not spread a request across them: each request runs in exactly one.

5. **Tell the team where its output lives.** Files and batches stay in the workspace where the creating request ran. A batch created by a request that ran in the default workspace stays in the default workspace, even if the new team sent it.

6. **Follow consumption afterward.** The Claude Console's Usage page (platform.claude.com/spending/api-usage) and Cost page (platform.claude.com/spending/cost) show what the organization uses and spends.